**Five assumptions to drop before restoring self-hosted Claude Managed Agents**

*"I'll have to point the server at the restored database."* No connection setting changes. The swap renames the restored database to the name that the current one had.

*"The swap wipes my current data from disk."* The current database survives under its old name plus `_upgraded`, and it stays until you delete it.

*"I removed that vault credential last week, so it's gone."* It was removed from the database that you are replacing. The backup carries the secrets that existed when it was taken, and the server can use them the moment it starts. For any vault credential replaced or removed since the backup, revoke the earlier one at the service that issued it.

*"We paused that schedule, so it won't run."* A pause, an archive, or an edit made after the backup doesn't carry over. With a backup from 0.20.0 or later, scheduled deployments run on the backup's schedules unless you pause them all in the restored database before a server starts.

*"Argo CD can stay as it is while I work."* On Kubernetes, a tool that manages the deployment with automated sync can revert your changes and restart components that you stopped. Turn its sync off before stopping anything. It goes back on only after everything runs again and the tool's source agrees with what you deployed.

One smaller habit is also worth correcting: the swap isn't finished at the rename. `ANALYZE` follows, rebuilding the statistics that PostgreSQL uses to plan queries. On Kubernetes, run it on the renamed database as the role from your connection string, and ignore warnings about system tables.